Normally, enabling a connector for a Claude organization leaves every member to authenticate with the outside service one by one. An organization that prefers a single authorization covering everyone, with the team inheriting access automatically the first time they log in, can use auto-connect. The option is offered on Claude for two plan types, Team and Enterprise.